Localizing a point-of-sale app into Portuguese involves a tedious loop: find the translation files, locate untranslated strings, replace them, create any missing file, run the build, and look up an occasional term. The developer expects to code a helper for each step before an agent can take over.

All of these steps map to built-in tools of `agent_toolset_20260401` in Claude Managed Agents:

| Step | Tool |
|---|---|
| Match file names by pattern | `glob` |
| Search text with a regex | `grep` |
| Open a local file | `read` |
| Replace a string in a file | `edit` |
| Write a file | `write` |
| Run commands in a shell session | `bash` |
| Search the web | `web_search` |
| Fetch content from a URL | `web_fetch` |

That makes eight tools. A bare toolset entry enables them all, so the developer lists the two web tools in `configs` and enables only those that the term lookups need.